**Writing and testing MCP server prompts**

MCP server prompts are pre-built instructions that clients send to Claude, and they should be detailed and specific rather than vague. A Markdown formatting prompt, for instance, can state its goal, identify the document, ask for headers, bullet points and tables as necessary, and name the 'edit_document' tool. Each prompt should also be tested thoroughly with different inputs, and the MCP Inspector can show the messages generated for each one.